An agent, an environment, and a memory store declared in separate files still need something that says they run together, and when. For the Claude API that is stated with `agent: ../agents/reviewer.md`, `environment_id: ../environments/cloud.yaml`, and a `resources` entry holding `path: ../memory_stores/review-notes.yaml` and `access: read_write`. The timing is a cron schedule:

```yaml
schedule:
  type: cron
  expression: "0 3 * * *"
  timezone: America/Los_Angeles
```

These fields form the frontmatter of a deployment, a Markdown file in `deployments/` applied with `ant apply` (`ant` CLI 1.30.0 or later). Each session opens with the prose written below them.